When a test load of a self-hosted Claude Managed Agents backup reports an error on Kubernetes, the retry starts from a fresh database. Resolve whatever caused the error, remove the `_restored` database, and repeat both the creation step and the load step. Cleanup after a finished test removes that database too, under the database administrator login. One SQL statement serves both occasions:

```sql
DROP DATABASE <database>_restored;
```